**Q: Litmus MCP credentials: where do they live, and who receives them?**

The Claude marketplace listing for Litmus MCP, the extension that connects Claude Desktop to Litmus Edge industrial devices, answers both parts. On storage, it says your credentials are kept in the operating system keychain. On transmission, it says they are "sent only to that server," meaning the Litmus MCP Server that you run on your own network and that the extension bridges Claude Desktop to. By the listing's account, then, the keychain holds the credentials, and your self-run Litmus MCP Server is their single destination.